**Someone on my team says StubHub had its first Claude use case live in about a month and a half. Does that hold up, and what happened after launch?**

It holds up: Anthropic's case study says StubHub launched its first Claude use case within six weeks. Work continued after that launch. Timothy Addison, Engineering Org Chief of Staff at StubHub, said, "It evolved into a continuous improvement loop—constantly refining, expanding, and optimizing the experience." He gave Anthropic part of the credit for the pace, saying, "The Anthropic team's support, expertise, and responsiveness helped us move quickly and confidently."